**Q: I got SDK error 30 while I was the one sharing. Is it telling me that I can't subscribe to my own stream?**

Yes. In the Zoom Meeting SDK for Windows, code 30 is `SDKERR_SHARE_CANNOT_SUBSCRIBE_MYSELF`, described as "Cannot subscribe to my own stream". The partner-built Zoom plugin for Claude lists it, in its guide for SDK v6.7.2.26830, along with five other sharing and view codes:

- `SDKERR_MEETING_NOT_SHARE_SENDER` (21) means that the current user is not the presenter.
- `SDKERR_MEETING_YOU_HAVE_NO_SHARE` (22) means that there is no sharing.
- `SDKERR_MEETING_VIEWTYPE_PARAMETER_IS_WRONG` (23) means that the `ViewType` parameters are incorrect.
- `SDKERR_MEETING_ANNOTATION_IS_OFF` (24) means that annotation is disabled.
- `SDKERR_NO_SHARE_DATA` (29) means that there is no raw data from sharing.